The finance director of a nonprofit theater is preparing for a board meeting. Trustees will ask who still owes the theater money, what it owes vendors, and how its overall position looks. She would rather ask Claude than export several reports herself.

Meridian Connector for QuickBooks, a plugin on the Claude marketplace that lets Claude read from QuickBooks Online, includes reporting tools for these questions. `get_aged_receivables` matches money owed to the theater, and `get_aged_payables` matches money the theater owes. `get_balance_sheet` covers the balance sheet. A further tool, `fetch_quickbooks_report`, is named for QuickBooks reports generally rather than one particular statement. Since access is set per company as read-only or read-write, she can decide which level the theater's company gets.